A tool schema change made partway through a Messages API conversation is treated by Claude Sonnet 5.6 as an edit to earlier turns. This matters during migration, because strict tools on this model return a 400 error for most keywords that aren't part of JSON Schema, and developers have to remove them. Making that cleanup while a conversation is still running falls under the rules for edits, and edits to earlier turns return errors by default on Claude Sonnet 5.6.